The 5-minute duration is the default lifetime in Claude's prompt caching. Prompt caching reuses a prompt prefix that a recent request cached, and this reduces both processing time and cost. The five minutes are not a one-time countdown: whenever the cached content is used, its lifetime is refreshed, and the refresh carries no extra cost. Content that keeps being used within that window therefore stays cached.